The near-match rule in the use-case-triage skill (ai-governance-legal plugin, Anthropic's claude-for-legal repository) covers a proposed AI use case that is similar, but not identical, to an entry in the team's use case registry. Claude is told to apply that entry's classification and to flag what it has done. The skill supplies the wording, with a placeholder for the entry's name: "This looks like [registered use case] — I'm applying that classification, but if the scope is meaningfully different, it may need its own assessment."